Granting `DeregisterAccountExternalStorage` permits deletion of a storage destination, meaning a bucket connection made for Enterprise Frontier Safeguards (beta) on Claude Platform on AWS. The S3 bucket itself is not deleted. It is an `aws-external-anthropic` action, allowed on `Resource: "*"` in a policy of your own. One limit applies: after a workspace uses the bucket, its storage destination can't be deleted.